**Claude apps gateway on AWS: every Bedrock call gives 502, log says `Could not load credentials from any providers`. Cause?**

The gateway container has no role of its own. This happens when the task runs on the ECS EC2 launch type without a task role, or when the pod runs on an EKS node without IRSA (an IAM role attached to the pod's Kubernetes service account). The gateway's AWS credentials then come from EC2 instance metadata, and IMDSv2's default hop limit of 1 stops that lookup inside a container.

Give the gateway a task role or IRSA, which is the preferred fix. Fargate task roles and IRSA don't use instance metadata, so gateway deployments on ECS Fargate with a task role, or on EKS with IRSA, aren't affected.